**Q: What does Claude Enterprise have on the security and admin side that Team doesn't?**

Both versions of Claude Enterprise, self-serve and sales-assisted, include ten items that the Team plan lacks:

- Claude Security
- Domain capture
- Migrating accounts using your domains
- Role-based access
- System for Cross-domain Identity Management (SCIM)
- Audit logs
- The Compliance API
- Custom data retention controls
- A HIPAA-ready offering
- Inference hooks

Claude's pricing page marks each one "No" for Team and "Yes" for both Enterprise plans, so none of them requires the sales-assisted version. Team does include domain verification and single sign-on (SSO), which are listed separately from domain capture and SCIM.